**An "office" label that is not necessarily Microsoft**

A travel company uses both Microsoft and Google productivity apps. Its developer finds Claude records whose app label names no specific program and adds a fallback that files them under Microsoft.

That fallback can misfile records. They are local sessions from the Compliance API, which gives Claude Enterprise organizations the conversations run on users' machines, and the label is `product_surface`. Values such as `office_agents/word` or `office_agents/google_docs` name the app. Bare `office_agents` means the app was not recorded, and the session came from either Claude for Microsoft 365 or one of the Claude add-ins for Google Docs, Google Sheets, and Google Slides. No other part of the response settles which. The developer should keep a separate "app not recorded" category and avoid assuming Claude for Microsoft 365.